A veterinary clinic's appointment assistant compiles cleanly, yet the program fails when it tries to turn Claude's tool input into a Java object. The developer had written `FindOpenSlot` inside `ClinicAssistant` as an ordinary inner class with no modifier.

The Anthropic Java SDK needs tool classes to be top-level classes or `static` nested classes. The rule comes from a dependency: the SDK deserializes tool inputs (the JSON parameters of a tool call) into instances of the class with the Jackson Databind library, `com.fasterxml.jackson.databind`. That library cannot instantiate a non-static inner class.

One keyword repairs it:

```java
class ClinicAssistant {
    @JsonClassDescription("Find an open appointment slot")
    static class FindOpenSlot {
        @JsonPropertyDescription("The kind of animal, e.g. cat")
        public String species;
    }
}
```

Moving `FindOpenSlot` out of `ClinicAssistant` so that it becomes a top-level class satisfies the requirement equally well.